**Avoiding a settings file in every WSL distribution**

Claude Code inside Windows Subsystem for Linux (WSL) normally reads its administrator-deployed managed settings from `/etc/claude-code/managed-settings.json` in each distribution. An administrator setting up Claude for Government, where Claude Code is in early access, can skip those files and have WSL consult the Windows configuration first. That configuration must be machine-level: either `C:\Program Files\ClaudeCode\managed-settings.json` or the `Settings` value under `HKLM\SOFTWARE\Policies\ClaudeCode`. The switch is one extra entry beside the existing keys, `"wslInheritsWindowsSettings": true`.